**If I tell Claude Opus 4.8 to report every possible bug in a code review, how do I sort the important findings from the noise afterward?**

Ask the model to label each finding with a confidence level and an estimated severity, then let a downstream filter rank on those two values. The same prompt can state which mistake you prefer: an extra finding that is later discarded is better than a real bug dropped silently. Recommended wording for Claude Opus 4.8:

```text
Your goal here is coverage: it is better to surface a finding that later gets filtered out than to silently drop a real bug. For each finding, include your confidence level and an estimated severity so a downstream filter can rank them.
```

These sentences follow an instruction to report every issue, including uncertain or low-severity ones.